GitHub Actions can execute a workflow file that arrives on a pushed branch before anyone reviews that file. The Sentry autofix quickstart, in which a Claude Managed Agents session pushes a fix for a Sentry error and a host server opens the pull request, accounts for this risk. When the agent's branch contains any change at all beneath `.github/`, the host refuses that branch.